A backend developer keeps retyping the same long prompt in Claude Code and wants guidance on turning it into a shortcut she can run with a slash. The guidance she needs is the command-development skill, version 0.2.0, in the plugin-dev plugin of Anthropic's claude-plugins-official GitHub repository. It covers how to create Claude Code slash commands, which are prompts saved as Markdown files.

The skill's description lists when it should be used. Those cases include requests such as "create a slash command", "add a command" and "organize commands". They also include questions about command structure, YAML frontmatter fields, dynamic arguments, file references and bash execution in commands, as well as interactive commands that use AskUserQuestion. Her request matches the first of these phrases directly.